Tomás administers laptops for a mobile game studio where developers work with Claude Code in the desktop app. Two requests land on his desk. The iOS lead wants only humans tapping through the simulated iPhone, and the web lead wants HTML pages opened from remote machines to display without running their scripts.

Claude Code has a setting for each. `disableMobileSimulatorTools` blocks Claude's tools in the desktop iOS Simulator pane. `disableRemotePreviewScripts` turns off scripts in HTML files that developers open in the desktop app's SSH and WSL sessions. Both keys are managed-only, so Tomás puts them in the managed settings that the studio deploys. Neither can go in a developer's user file (`~/.claude/settings.json`) or in a project's `.claude/settings.json` or `.claude/settings.local.json`.